**Comparing three groups of tools in the Flexport plugin for Claude**

The tool names of the Flexport plugin in the Claude marketplace follow different patterns depending on their subject. Three groups show the contrast.

*Shipment tools have no shared prefix.* There are two, and each begins with its verb: `browse_shipments` uses the plural noun and `track_shipment` uses the singular. One more tool in the plugin is also named verb first without a group prefix, `list_active_company_users`.

*Network search tools all start with `network_search_`.* Five tools carry this prefix, and only the ending changes:

- `network_search_addresses`
- `network_search_company_entities`
- `network_search_google_addresses`
- `network_search_hs_codes`
- `network_search_ports`

Addresses appear twice in this group, once as `network_search_addresses` and once as `network_search_google_addresses`.

*Quote and pricing tools start with `rates_`, followed by a verb.* Six tools belong here:

- `rates_browse_quote_requests`
- `rates_get_quote_details`
- `rates_get_quote_request_details`
- `rates_request_rate`
- `rates_search_instant_price`
- `rates_evaluate_total_price_from_instant_price_search`

The network group keeps one verb, search, across all five names. The quote and pricing group varies its verbs among browse, get, request, search and evaluate. Two of its names differ by a single word: `rates_get_quote_details` and `rates_get_quote_request_details` are separate tools, and only the second contains "request". The verb browse occurs in two groups, in `browse_shipments` and in `rates_browse_quote_requests`, and the verb search occurs outside the network group in `rates_search_instant_price`.